**Worked example: preparing a new search campaign with Adspirer Search Ads**

Suppose a marketer at a bicycle shop wants a new Google Ads campaign and uses Adspirer Search Ads, the Claude plugin from Adspirer for Google Ads and Microsoft Advertising. The job can be divided into four stages.

**Reviewing the current account.** According to the plugin's listing, it can review search terms, add negative keywords, find wasted spend, and check impression share and Quality Score. The marketer begins with these checks on the campaigns that already exist.

**Researching keywords.** Next comes keyword research. The listing says the plugin researches Google keywords with live CPC (cost per click) and search volume, so the marketer can compare candidate bicycle terms on both figures.

**Studying competitors.** The marketer gives the domains of two rival shops to the `adspirer-search-competitors` skill. The skill researches public competitor ads and messaging for domains that the user supplies, so the choice of rivals rests with the marketer.

**Planning and creating.** With the research done, the `adspirer-search-campaigns` skill plans the campaign from it. Creation is user-approved, and the campaign is created in a paused state. Had the marketer wanted a Microsoft Advertising campaign instead, the same skill would apply on the same terms, since it covers either platform.

At the end of these stages, the shop has an approved campaign in Google Ads that is paused and not yet running.